`first_page` is a handy variable name for the page object that a `list()` call returns in the Anthropic Python SDK. Keeping that object gives manual control over pagination, as an alternative to a `for` loop that auto-paginates. Its methods for this are `has_next_page()`, `get_next_page()` and `next_page_info()`. The page's items are in `first_page.data`, and `first_page.last_id` is the cursor. For Claude Message Batches:

```python
first_page = client.messages.batches.list(limit=20)
for batch in first_page.data:
    print(batch.id)
print(first_page.last_id)

if first_page.has_next_page():
    second_page = first_page.get_next_page()
```